Halfway through processing a call, Kwame's server discovers that it needs a detail from the application. His first idea is to fire a question of his own back down the connection and wait for the application to reply to it.

That design breaks the Model Context Protocol (MCP) specification, revision 2026-07-28. Servers **MUST NOT** initiate JSON-RPC requests, and clients do not send JSON-RPC responses, so a conforming client would not reply to Kwame's question. Requests travel only from client to server, and responses only from server to client.

When the missing input is sampling, elicitation or roots, MCP offers the Multi Round-Trip Requests pattern instead. Kwame's server answers the pending request with an `InputRequiredResult`, and the client retries that request with the matching `inputResponses`. The question reaches the client inside a response, and the answer comes back inside a new client request.